A developer whose in-client Zoom app shows a "blank panel", or who asks about a "domain allowlist", is using phrases that one skill in the Zoom plugin lists as triggers. So is someone who mentions "zoom app", "in-meeting app", "layers api", "immersive mode", "camera mode", "collaborate mode", "in-client oauth", "zoom mail", "runningContext" or "zoomSdk". All of these belong to the trigger list of `zoom-apps-sdk`, part of the partner-built Zoom plugin in Anthropic's knowledge-work-plugins repository. That skill refers anyone who needs help with OAuth authentication flows to the `zoom-oauth` skill.